**Screenshots in, text out**

Say an application submits a long document along with several screenshots and wants a written summary back quickly. It needs a model that reads both text and images, returns text, and has room for large inputs. Claude Haiku 5.5 (`claude-haiku-5-5`) meets those needs on Claude Platform: up to 1M tokens fit in its context window, and a synchronous Messages API call can generate as many as 128K output tokens. Images are an input type only, since the model produces text.